Agent Identity, Cloud IAM, and Agent Gateway are the three tools that the Anthropic and Google Cloud webinar "Claude on Google Cloud: Monitoring and Securing Agents at Scale" names for agent identity and policy. The session teaches how to use them to give each agent a scoped identity and to enforce policies at two levels, per agent and per user.